Attaching a screenshot to a batch's last `tool_result` is an option for applications using Claude's computer use toolset (`computer_toolset_20260801`). A batch is several actions returned in one response. When it doesn't end with `screenshot`, the application can capture the screen and include it as an extra `image` block, so Claude always receives the current state and no round trip is spent asking.

```json
{
  "type": "tool_result",
  "tool_use_id": "toolu_01Ppr3sZ3TnE9m6VUu4RyH2K",
  "toolset_name": "computer",
  "content": [
    { "type": "text", "text": "OK" },
    {
      "type": "image",
      "source": { "type": "base64", "media_type": "image/png", "data": "iVBORw0KGgo..." }
    }
  ]
}
```